Devon's automation host gets rebooted for patches, sometimes while Claude Code is in the middle of running a shell command. He has `CLAUDE_CODE_RESUME_INTERRUPTED_TURN=1` set so the interrupted turn continues, but the continued turn shows no trace of the command that was running at the moment of the reboot.

That matches the default: interrupted tool calls can be dropped before the turn continues. In Claude Code v2.1.309 or later, setting `CLAUDE_CODE_RESUME_SHOWS_CUT_OFF_CALLS` to `1` keeps those calls in the turn and marks them as cut off.

```bash
export CLAUDE_CODE_RESUME_INTERRUPTED_TURN=1
export CLAUDE_CODE_RESUME_SHOWS_CUT_OFF_CALLS=1
```

Devon should not count on seeing every call. Even with `1`, Claude Code can still drop some, for example calls to subagents, skills, workflows, and tools that wait on a person.